A Conditional Access policy may block the connection between Claude and Microsoft 365. The sign is that Microsoft keeps asking you to verify, or sends you back to sign in, while you're connecting Claude's Microsoft 365 connector. If you see this, ask your Microsoft Entra administrator to consult the Claude help center entry "Conditional Access is blocking the connection".